**We're scoping the engineering work for adding the bash tool to our Claude API product. What does Claude take care of, and what lands on our team?**

Claude makes one decision: which command to run. It expresses that choice in a `tool_use` block. The bash tool (`bash_20250124`) is a client tool, meaning Claude never executes anything itself, so the rest belongs in your estimate. Your application owns three things:

- **The shell process:** a long-lived bash session that you start, keep alive and restart.
- **The timeout:** logic that kills the shell and every process it started when a command hangs, then restarts the session.
- **The safety checks:** command validation, plus isolation of the whole session in a container or virtual machine.

Your code also sends each command's output back to Claude in a `tool_result` block.